An Interest Group (IG), the Model Context Protocol (MCP) community's format for discussing and collecting problems, has a single retirement condition under SEP-1302, a proposal created on 2025-08-05. It is retired only when community moderators or core+ maintainers decide that it is not meeting expectations. The consequence is that a successful IG lives on in perpetuity. SEP-1302 is Final and does not reflect changes made after finalization.